**Can Claude Admin API organization webhooks notify me about anything in my org, like new members or spending?**

Not as launched. The `/v1/organizations/webhooks` endpoints, added to the Admin API in beta on October 20, 2026, registered webhook endpoints for two event types. Both concern user profiles, which identify the end customer behind each API request:

1. Anthropic restricts or bans one of your organization's user profiles.
2. That restriction or ban ends.

The second event tells you when an affected customer's restriction or ban is over. Calls used the `webhooks-2026-10-07` beta header, and access was by request: you contact your Anthropic account team. For spending data, look at the Usage and Cost Analytics API, which launched in beta on October 29, 2026.